**Worked example: one person, two Claude accounts**

Priya has a Claude account on her company's Team plan. At home she has a personal Claude Pro account, which she also uses with Claude Code. She notices that prompts she wrote last week still appear in her work account, and she wants to know why, and whether the same explanation covers everything she does with Claude.

*Step 1: explain the work history.* On Team and Enterprise plans, prompts and conversations are maintained in the product so that users can view their conversation history there. Last week's prompts are showing as intended.

*Step 2: classify the work account.* Anthropic's guidance on deleting data sent via Team and Enterprise plans is about its commercial products, a group that includes Claude for Work and the Anthropic API. That guidance is the one to read for her company account.

*Step 3: classify the personal account.* Claude Pro belongs with Claude Free and Claude Max among Anthropic's consumer products. Data deletion for those is explained in separate guidance.

*Step 4: classify her Claude Code use.* Claude Code counts among the consumer products when it is used by an account on the Free, Pro or Max plan. Priya uses it from her Pro account, so the consumer guidance covers it.

*Result.* Priya reads the commercial guidance for her Team plan chats, and the consumer guidance for both her Pro conversations and her Claude Code use on that Pro account.